**`proxy.example.internal:8080`**

`proxy.example.internal:8080` is the placeholder proxy address in the Claude Code HIPAA settings example, published in the anthropics/claude-code GitHub repository. It appears in four proxy variables, and each must be changed to the organization's own proxy before deployment. Left unedited, the placeholder stops Claude Code from starting. Organizations that have no proxy delete those four lines along with the two `NO_PROXY` lines.